After rotating credentials, a developer at a brewery-management software firm needs the smallest possible request to confirm that the existing Claude reporting job can still read organization-wide numbers.

A seven-day daily report from the legacy Usage and Cost API works as that check. It takes a start time, an end time, and `bucket_width=1d` for one interval per day, plus two headers:

```bash
curl "https://api.anthropic.com/v1/organizations/usage_report/messages?\
starting_at=2025-01-08T00:00:00Z&\
ending_at=2025-01-15T00:00:00Z&\
bucket_width=1d" \
  -H "anthropic-version: 2026-10-21" \
  -H "x-api-key: $ANTHROPIC_ADMIN_KEY"
```

The `x-api-key` header carries the Admin API key, since the endpoint is part of the Admin API. Keys scoped to a single workspace don't work. The API supports Claude Console organizations and isn't available to Claude Enterprise organizations. Anything built from scratch should use the Usage and Cost Analytics API, which is in beta.